**Will `docker compose down` wipe my agents? I want to power off the self-hosted Claude Managed Agents quickstart stack overnight and pick it up tomorrow.**

Your data survives. Go to the terminal you use for `docker compose` commands (not the one where you pointed the `ant` CLI at your server) and run:

```bash
docker compose down --remove-orphans
```

What goes away is the containers. The database stays, and so do the volumes holding your sessions' files. Take care not to append `-v`: that variant deletes the database and is the first step of permanently erasing your agents and sessions.